**Seeing how much Claude changed and opening the diff**

A pair of numbers like `+42 -18` in a Claude Code cloud session reports lines added and lines removed, counted across the session. They show up once Claude has pushed its work to a branch. To get from the totals to the actual edits, click the numbers, which brings up the diff view. Look for them in the panel next to the chat, on the card labeled **Changes**.